Billing a client can mean a single charge, a recurring one or a subscription, and a freelancer can ask Claude to create an invoice of any of these three kinds in Bonsai. Line items can be added, and hours already recorded through time tracking can be billed. These abilities appear under Invoices, the last of the key features that the Bonsai plugin lists in the Claude marketplace.